**The Safety Cases API and Enterprise Frontier Safeguards for customer traffic**

The Safety Cases API is part of Enterprise Frontier Safeguards, the Messages API feature that gives eligible organizations Zero Data Retention with Claude's most capable models. It lets an organization's own tools list Safety Cases, read their flagged messages and send the team's response. Enterprise Frontier Safeguards for customer traffic lets an approved company offer Enterprise Frontier Safeguards to its own eligible customers.